Something looks unfinished in the eval report for a crochet-supply shop's product-description writer, in two separate places. The Summary chart has a y-axis tick reading `6.838607594936709`, and a performance column in the table shows `$0.000` from top to bottom. The developer wonders whether Claude's scores are wrong.

In the claude-api skill's full eval viewer, each symptom points to a missing piece. Axis ticks should be short, readable numbers, so a long tick like that one means there is no formatter. Perf columns should carry non-trivial values, so a column filled with `$0.000` or `0` means the runner (the script that executes the test cases) did not emit that field. The zeros are an absence of data and say nothing about real cost. She makes the fixes in `_state.json` or the runner's output, rebuilds `report.html`, and checks both places again.